Confirming that the real artifact behaves is a verifier's job, while tests and typechecks belong to CI. That division of labor is the position taken by a workshop sample in anthropics/cwc-workshops, which has the verifier run the app, drive it and read what actually appears. The sample's phrase for this principle is "runtime observation at the surface", and the Vite + React todo app built around it is named Verifiable React.